A wall display at a radio station shows a lamp for the overnight playlist job: green for busy, amber for "needs a person". One night every helper appears quiet, yet the lamp stays green, and the developer suspects a bug.

The lamp reads the session `status` (`Status` in C# and Go) from Claude Managed Agents (beta), which aggregates the activity of all session threads, one per agent. A single `running` thread makes the whole session `running`. A workflow run that is still running can also keep the session `running`, even while none of its threads is working, and that can explain quiet helpers under a green lamp.

For amber, the display should watch for `idle`. The session has that status when no thread is working and a thread waits on the client, which here is the station's own application.